At a bike-rental startup, the lead engineer tidies up workspaces from her terminal a few times a month. She would prefer not to keep a stored organization secret on her laptop for such occasional work.

In a Claude Console organization, a token with the `org:admin` scope suits her. The token is short-lived and acts as a person or a service account, and it reaches the whole organization. It fits a person at a terminal, and it also fits an automated job whose platform has an identity provider.

She gets the token by signing in with the `ant` CLI and the `org:admin` scope, which requires the admin role. An automated job would use Workload Identity Federation, with a federation rule that grants the scope. With only `org:admin`, the token can't call Claude, so testing prompts takes another credential.